Case-set audit tiers differ in reach. They apply to an eval, a scored test suite for a Claude API application, whose case set is the collection of items it tests. Tier 1 is a script that touches every case. Tier 2 is a close read limited to a sample of twenty to fifty cases. Tier 3 is an LLM auditor that makes one model call per case, meant for sets beyond a few hundred items. The split exists because harness and grader code can be read end to end, while hundreds of cases cannot.